**Our security group tried to find Claude Mythos 5.2 as a self-serve option and came up empty. Is there a waitlist or something?**

Access to Claude Mythos 5.2 runs through verification. Anthropic offers it only to organizations that have been verified through one of its verification programs, and the Cyber Verification Program is one example. There are two ways to ask for it: apply to the program that covers your use case, or contact your Anthropic account team.

For planning purposes, Claude Mythos 5.2 offers the same capabilities as Claude Fable 5.2 and shares its specifications and pricing. That means a 1M-token context window, 128K max output tokens, and base prices of $8 per million input tokens and $40 per million output tokens, so Claude Fable 5.2's numbers work for your estimates.